A ski-resort concierge app copied a tool definition from a colleague's newer project so that Claude's function arguments would stream as they are generated. Before merging, the developer checks `package.json` to see whether the copied form fits her installed SDK.

The flag is `eager_input_streaming: true`, which keeps the Claude API from buffering tool input, and its placement depends on the `@anthropic-ai/sdk` version. The beta helper `betaZodTool` takes it as an option from 0.136.0 onward. On releases before 0.136.0, it is added by spreading the tool that the helper returns.

```typescript
const options = {
  name: "get_weather",
  description: "Get current weather for a location",
  inputSchema: z.object({ location: z.string() }),
  run: async ({ location }) => `Snowing in ${location}`,
};

// 0.136.0 and later
const current = betaZodTool({ ...options, eager_input_streaming: true });

// before 0.136.0
const earlier = { ...betaZodTool(options), eager_input_streaming: true };
```

The helper is imported from `@anthropic-ai/sdk/helpers/beta/zod`.